# Callback and token endpoint side by side in self-hosted Claude Managed Agents

Before it calls a model gateway with a short-lived token, a self-hosted Claude Managed Agents server may contact two services. This applies with `inference.provider: gateway` and `inference.credentials.supplier: oauth_exchange`. The first service is an HTTP callback that returns a signed assertion. The second, when configured, is an OAuth token endpoint that accepts the assertion and issues a token. Setting names in the table are relative to `inference.credentials`.

| | Assertion callback | Token endpoint |
| --- | --- | --- |
| Needed? | Always | Optional, as a group |
| Address | `assertion.url` | `exchange.token_url` |
| Also required | `assertion.auth.type` | `exchange.grant_type` |
| Trusted certificate authorities | `assertion.auth.ca_file` | `exchange.ca_file` |

**One service or two.** Omit the `exchange` group, and the server hands the gateway what the callback returns. Include it, and the server exchanges the assertion first.

**Authenticating to the callback.** There are two types. `mtls` requires `assertion.auth.cert_file` and `assertion.auth.key_file`, the paths of the server's client certificate and of that certificate's private key. `bearer_file` requires `assertion.auth.token_file`, the path of a file that contains the bearer token.

**Shaping the exchange request.** One example of a grant type is `urn:ietf:params:oauth:grant-type:jwt-bearer`. `exchange.encoding` accepts `form`, the default, or `multipart`. To request scopes, list them in `exchange.scope` with spaces between them.

**Trust.** Each `ca_file` is the path of a PEM file, is optional, and has no default. One names the authorities trusted for the callback, and the other names those trusted for the token endpoint.